Some contract issues are not legal calls at all and belong with the business owner instead of legal leadership. Others arise because the value is above someone's approval authority, because a term falls outside the playbook's fallbacks and needs a more senior decision, or because an always-escalate item appears. These four categories are called business decision, dollar threshold, term deviation and automatic trigger in the escalation-flagger skill of the commercial-legal plugin, published in Anthropic's claude-for-legal repository.